**Briefing: conversations, artifacts and lookup tools in the Orion plugin**

*Subject.* Orion by Gravity is a plugin for Claude, found in the Claude marketplace.

*What the listing claims.* Orion is said to work around the clock, 24/7. In that time, by the listing's account, it analyzes trends, uncovers opportunities and prepares the user's next move before the user has logged in.

*Conversation tools.* A tool is a named operation that the plugin provides. Four tools belong to the conversation group: `create_conversation`, `ask_orion`, `list_conversations` and `get_conversation_history`.

*Artifact tools.* Three tools have "artifact" in their names: `list_artifacts`, `get_artifact` and `delete_artifact`. The last of these is the only tool on the listing whose name begins with `delete_`. No tool for deleting a conversation, project or user appears there.

*Remaining single tools.* Five more tools each name a subject that no other tool names:

- `list_projects` names projects.
- `search_wiki` names a wiki, and it is the only tool with the `search_` prefix.
- `list_users` names users.
- `list_recommendations` names recommendations.
- `get_company` names a company.

*Limits of the listing.* The marketplace page shows each tool as a bare name. It gives no inputs or outputs for the tools, and it does not say what Orion stores as an artifact or what the wiki contains.